**Q: I believe Attentive's MCP server has a single tool for getting rid of a journey, a delete call. Have I got that right?**

No. The tool list on the Claude marketplace listing for Attentive has both `archive_journey` and `delete_journey` as separate entries. The Attentive MCP server connects an Attentive account to Claude and other AI assistants, and its tools for automated journeys include:

```
create_journey
create_journey_draft
add_journey_node
delete_journey_node
archive_journey
delete_journey
get_journey
```

Creation also has two entries, `create_journey` and `create_journey_draft`. Another pair, `add_journey_node` and `delete_journey_node`, is named for a journey's nodes, and `get_journey` is named for the journey itself. The listing says that the server instructs AI assistants to request your confirmation before changing live programs.